**Q: We run a lot of Slack channels and I'm trying to work out whether Claude Tag Bundles are worth setting up. What situations are they meant for?**

A Bundle packages access (connectors, repositories, plugins, credentials, domains) under one name, with optional instructions for Claude. It fits when Claude should have identical access in multiple Slack channels or throughout a workspace. It also suits automation, where a pipeline grants each team its tools. Revoking is another use: you can take back access that a channel or workspace received earlier. Finally, Bundles are the right choice when the instructions for a set of tools need updating. For programmatic work, use the Claude Tag API, which is in beta and open only to Claude Enterprise organizations.